Holding a single thread id copied from a log line, a freelance developer wants to tell his client which model gave the second opinion on a design, whether it finished, and what it cost.

One call in Claude Managed Agents (beta header `managed-agents-2026-04-01`) covers all three. The second opinion came from an advisor, a more capable model consulted mid-turn, and each consultation is a session thread. He retrieves it with the thread id and the session id, using the Python SDK (`anthropic>=0.121.0`):

```python
BETAS = ["managed-agents-2026-04-01"]
thread = client.beta.sessions.threads.retrieve(thread_id, session_id=session.id, betas=BETAS)
print(thread.agent.type, thread.agent.model, thread.status)
print(thread.usage.input_tokens, thread.usage.output_tokens)
print(thread.usage.list_cost.amount)
```

For a completed consultation, `agent.type` is `advisor` and `status` is `terminated`. The amount is the cost at the advisor model's public list price, given as an integer string in minor units of USD, so "131" is $1.31.